Oliver, an equity research analyst, receives summaries from an assistant that pulls company numbers over the Model Context Protocol (MCP). A revenue figure appears without any hint of which report or quarter it belongs to, so he opens filings one by one until he finds a match.

The MCP Financial Services Interest Group (FSIG) discusses this kind of problem under the topic of data lineage and citation, meaning how clients can trace financial data returned through MCP to its source and preserve citations when presenting it. The group illustrates the topic with this question: "Can a reader trace a reported figure to the filing and reporting period it came from?" It is an illustrative discussion question and is not a predefined deliverable. Oliver, or the developers behind his tool, can raise the use case in `#financial-services-ig` on the MCP Contributors Discord.